While testing a new sandbox, a penetration tester hired by a retail chain looks for a way that a confined command could get code to run unconfined. The chain's Macs start Code sessions in Claude Desktop on 3P through a corporate launcher that runs Claude Code inside the company's own sandbox.

She finds one route in the repository's Claude Code settings. A command can add a worktree hook there, and Claude Desktop itself runs that hook, outside the launcher's sandbox. The same applies to worktree hooks that come from a user's plugin.

The fix is a single key: the administrator sets `allowManagedHooksOnly` to `true` in Claude Code's managed settings. Until that is set, worktree hooks of a repository or a user's plugin run outside the sandbox. The key stops more than worktree hooks, so the administrator should check its other effects on user hooks before rollout.